`voice-profile.md` in Anthropic's Small Business plugin states that "Every owner edit is a signal." When the owner changes a draft, Claude is told to ask what the change was about and record it, so that a correction made once never needs making twice. The record is appended to the profile's Updated line, without overwriting it, which keeps the reasoning visible. The file's example entry for a sample owner reads:

```
Updated: 2026-08-14 — cut "Just following up" from follow-ups. Ray: "sounds
         like I'm nagging." Replaced with a specific reason each time.
```